The `/oss-review` skill, part of the ip-legal plugin in Anthropic's claude-for-legal repository, gives its lowest severity rating, 🟢 Low, in two cases. A permissive license qualifies when its obligations are already satisfied. A copyleft license qualifies when it sits in a deployment model that doesn't trigger it; the skill's example is a GPL library used internally only, with no redistribution. The other levels on the scale are 🔴 Critical, 🟠 High and 🟡 Medium.